How many Claude Opus models can sort content into categories and answer in JSON that fits a developer's schema? On Claude Platform the count is seven. Three IDs begin with `claude-opus-5`: `claude-opus-5` itself, `claude-opus-5-5` and `claude-opus-5-6`. Four begin with `claude-opus-4`: `claude-opus-4-8`, `claude-opus-4-7`, `claude-opus-4-6` and the dated `claude-opus-4-5-20251101`. Each of them supports the feature behind that behavior, structured outputs.